**Migration guide: replacing built-in tool search with semantic retrieval**

The Claude API ships two built-in tool search variants, regex and BM25. A team that wants embedding-based retrieval or semantic search can write its own search tool, run it client-side, and keep on-demand loading.

**What changes.** Claude calls your search tool like any other custom tool. Your code picks the matches and replies with an ordinary `tool_result` whose content array holds `tool_reference` blocks, each naming one tool:

```json
{
  "type": "tool_result",
  "tool_use_id": "toolu_your_tool_id",
  "content": [{ "type": "tool_reference", "tool_name": "discovered_tool_name" }]
}
```

Don't copy the `tool_search_tool_result` blocks seen in old responses. That format is server-side and internal to Anthropic's built-in search, so client-side implementations always use the standard shape above.

**What stays.** The API turns each returned reference into a full definition for Claude, exactly as it does for built-in search. A deferred tool that has `input_examples` (tool use examples) gets them expanded together with its definition once Claude discovers it.

**What to keep in sync.** Your search index and the top-level `tools` parameter are now two lists. Every name the index can return needs a complete definition in `tools`, normally deferred:

```json
{
  "name": "my_tool",
  "description": "Full description here",
  "input_schema": { "type": "object" },
  "defer_loading": true
}
```

If a tool is removed from `tools` but your search still references it, the request fails with HTTP 400 and a message of the form "Tool reference 'unknown_tool' not found in available tools".